To keep an analytics job away from uploaded documents, the developer of a resume-feedback app writes a `Deny` on `aws-external-anthropic:*File` for Claude Platform on AWS. Two surprises follow: the job can still list uploads, and it can no longer read user profiles.

Both come from how the suffix pattern matches. IAM action matching is case-insensitive, and "Profile" ends in "file", so the deny also catches `CreateUserProfile`, `GetUserProfile`, `UpdateUserProfile` and `DeleteUserProfile`. It does match `CreateFile`, `GetFile` and `DeleteFile`, but `ListFiles` escapes because its name ends in "files".

The same mismatch would affect an `Allow`. When a policy should grant or deny only Files API actions, it names all four instead of using `*File`:

```text
aws-external-anthropic:CreateFile
aws-external-anthropic:GetFile
aws-external-anthropic:ListFiles
aws-external-anthropic:DeleteFile
```